**`/claude-api` prompts: migrate or only check**

`/claude-api` is a command that can perform a Claude API project's move from extended thinking to adaptive thinking, or preview it. This prompt does the migration:

```text
/claude-api migrate from extended thinking to adaptive thinking in this project, as https://platform.claude.com/docs/en/build-with-claude/extended-thinking/migration describes
```

This one checks what would break and instructs against edits:

```text
/claude-api check what moving off extended thinking changes in this project, as https://platform.claude.com/docs/en/build-with-claude/extended-thinking/migration describes. Don't edit code.
```

Each prompt cites the same migration page by URL.